**What Claude's Office add-in sends to Anthropic when inference runs elsewhere**

Running inference on your own infrastructure does not end all traffic between Claude's Office add-in and Anthropic. Feature usage, performance timings, error rates and similar operational telemetry still travel to Anthropic, while prompts and Claude's responses stay off those connections. Account details are added if the user belongs to an organization that manages the add-in from the Enterprise Admin Console. Two destinations are involved: the add-in loads its interface from `pivot.claude.ai`, and it evaluates feature flags with `claude.ai/api/`.